A permits officer has a PDF application form in SharePoint. Claude quotes its questions accurately, but it can't fill in the blanks. She asks her administrator whether broader permissions would help.

They would not. The Microsoft 365 connector in Claude Desktop (Claude for Government) gives Claude the text of a PDF or Office file, not the file itself, whichever permissions are selected. Claude can therefore read such a file through the connector but cannot fill it in or change part of it.

To have Claude complete the form, the officer downloads the file and attaches it in Cowork. Attaching it in Chat also works when **Advanced file analysis** is turned on. The same route applies when she wants Claude to change part of an Office file stored in OneDrive or SharePoint.